A step with `uses: actions/github-script@v8` can fetch the GitHub OIDC identity token in JavaScript for Workload Identity Federation, the mechanism that trades this token for a short-lived Anthropic access token for the Claude API. Its `script` loads `fs`, awaits `core.getIDToken` with the audience `https://api.anthropic.com`, and writes the result to `/tmp/gha-jwt`. The GitHub Actions workflow or job must have the `id-token: write` permission.

```yaml
- name: Fetch GitHub OIDC token
  uses: actions/github-script@v8
  with:
    script: |
      const fs = require('fs');
      const token = await core.getIDToken('https://api.anthropic.com');
      fs.writeFileSync('/tmp/gha-jwt', token);
```